Suppliers send a wine importer their price sheets as PDFs, and a developer wants Claude to read out the text the same way each time. His draft opens by spelling out what PDF stands for, says that a library is needed, and reminds Claude to install it with pip.

In an Agent Skill on Claude Platform, where instructions live in `SKILL.md`, a version like that runs to roughly 150 tokens and is too verbose. Claude can be assumed to have information about PDFs and about how libraries work. About 50 tokens do the job: name the Python library pdfplumber and show the code.

````markdown
## Extract PDF text

Use pdfplumber for text extraction:

```python
import pdfplumber

with pdfplumber.open("file.pdf") as pdf:
    text = pdf.pages[0].extract_text()
```
````

He should replace his draft with this block.